A regional sales director types requests the way he talks in the hallway, with first names and three-letter abbreviations. He wonders how an assistant could ever act on them.

The memory-management skill in Anthropic's productivity plugin states its goal as transforming shorthand into understanding, and it illustrates this with a made-up example:

```
User: "ask todd to do the PSR for oracle"
              ↓ Claude decodes
"Ask Todd Martinez (Finance lead) to prepare the Pipeline Status Report
 for the Oracle Systems deal ($2.3M, closing Q2)"
```

The skill says that request is meaningless without memory. With memory, "todd" becomes a specific person who prefers Slack, "PSR" becomes a named weekly sales document, and "oracle" means the Oracle Systems deal rather than the company. The director's own shorthand would be decoded from the entries recorded in his memory files.